**Passing text from a Claude Code hook to Claude**

A hook script in Claude Code has no means of launching a `/` command or a tool call, because stdout, stderr and the exit code are the only channels a command hook has. An HTTP hook swaps those for its response body. What a hook can do is hand Claude some text, which arrives as a system reminder and is read as plain text. The field that carries such text is `additionalContext`.